**We run Claude for M365 through Bedrock rather than Claude accounts. Does an account switch still clear the Outlook data?**

That depends on how you manage the add-in. On a third-party platform connection, such as your own Bedrock, Vertex AI, Azure, or gateway endpoint, only signing out triggers the deletion of Claude for Outlook data that happens when a sign-in ends. The exception is an organization that manages the add-in from the Enterprise Admin Console. For its members, both events apply: signing out, and an account switch in which a different Claude account opens Claude for Outlook and selects "Delete and continue".

In Claude for Government, only signing out deletes this data.